**Q: To allow every inference geo on `anthropic_beta_workspace`, I just write `allowed_inference_geos = "unrestricted"` as a plain string, yes?**

A: Not in Terraform. In the Anthropic Terraform provider, `data_residency.allowed_inference_geos` is a List of String, so the API value "unrestricted" is written as the one-element list `["unrestricted"]`:

```terraform
data_residency = {
  allowed_inference_geos = ["unrestricted"]
}
```

The argument lists the inference geos that are permitted for the workspace. It takes either that value, which allows all geos, or a list of specific geos. If you omit it, it defaults to 'unrestricted'. Deleting the argument from the configuration later does not restore that default, because removing it keeps the current value.